**Q: If two workers out of a `/math-proof:siege` wave fail, does the skill rerun the whole wave?**

No, only the queries that did not come back answered. In the math-proof plugin's `/math-proof:siege` skill, a wave is a batch of workers launched in parallel, one per query file. Each unanswered query gets one relaunch with a fresh worker, all in one message, and nothing is launched for queries already answered. If a query was reported "partial", meaning its worker wrote something but never finished, the new worker's prompt carries an extra paragraph that hands it the unfinished file. When the relaunched workers have all returned, the bookkeeping script's `answers` command is run again on all the wave's query stems, which leaves the answered ones unaffected.